Nothing seems to move, then an error flickers past, then a dashboard stays empty. A developer adding Claude to a laundromat machine-status app wonders whether to start the whole registration over.

All three symptoms are known parts of setting up Claude Platform on AWS, the Anthropic-operated offering accessed through an AWS account, and they call only for waiting or dismissing.

- **The still page.** Sign-up takes a few minutes. While AWS provisions the account, the **Sign-up in progress** banner is static and has no progress bar. The developer stays on the page, which redirects automatically.
- **The flicker.** A "Not found" message might appear briefly during the sign-in redirect and can be dismissed.
- **The empty dashboard.** After the first API call, data can take a few minutes to appear on the Usage page of the Claude Console.